**Q: I hand the Anthropic Python client a custom transport built with `httpx`. Does that survive the upgrade to `anthropic` 1.x?**

It needs an edit. The `anthropic` Python SDK 1.x moved its HTTP layer from `httpx` to `httpx2`, the maintained fork. Every HTTP object that you pass to the SDK or receive from it must now come from `httpx2`, and that includes custom transports, auth flows and event hooks.

Rebuild those objects from `httpx2` imports. Once your own code imports the package directly, declare it as a dependency:

```
httpx2>=2.0
```

Code that uses `httpx` for unrelated requests and never exchanges objects with the SDK can stay as it is. An application can also call `httpx2.alias_httpx()` at the top of its entry point in place of editing imports.